Every quarter, a bookkeeper named Luis drags receipts and ledgers from his computer into a chat window, waits for Claude's results, downloads them, and moves them back into the right folders. The shuffling takes longer than the analysis.

Claude Cowork on desktop removes those steps. Cowork, the feature where Claude carries out multi-step tasks on paid plans, can read from and write to local files directly on desktop, with no manual uploads or downloads. Luis starts a Cowork task in the Claude Desktop app and describes how the files should be organized or summarized.

The session itself runs in the cloud, and Claude reaches his computer through the app. For local file access, the Claude Desktop app for macOS or Windows must be open and connected.